A settings form in an escape-room puzzle builder allows only letters, digits and hyphens in the model field. It rejects `claude-haiku-4-5@20251001`, and the developer wonders whether a colleague mistyped the value.

The value is valid on Claude Models on Google Cloud (Google managed). For models earlier than Claude 4.6, that offering takes the Claude API ID with `@` replacing the hyphen before the snapshot date. Claude Models on Google Cloud (Anthropic managed) uses the Claude API ID unchanged.

```
Google managed:    claude-haiku-4-5@20251001
Anthropic managed: claude-haiku-4-5-20251001
```

Both strings name the same model. Because the puzzle builder calls the Google managed offering, its validation rule has to permit `@`. The difference stops at Claude 4.6: that model and later ones use their Claude API IDs on both offerings.